**I'm porting an old tool loop that ran without thinking. It indexes content by position, saves only the tool call, and trims history. What has to change?**

All three. Any Claude API agent with thinking (reasoning returned in thinking blocks) needs three habits, and each replaces one of yours.

First, read content blocks by `block.type`, because a thinking block may or may not be present. Second, send each response back whole by appending `response.content` as the assistant message. If the loop edits or rebuilds thinking blocks, the API returns a 400 error. Third, only add to the history. Preserved thinking ties each thinking block to what came before it, so earlier messages should stay as they are.